`ip_allowlist_ip_ranges` is a `string_list` setting returned by the Compliance API from `GET /v1/compliance/organizations/{organization_id}/settings`. Its strings are the IP addresses and ranges that can access the organization, and it corresponds to the admin setting "IP allowlist". The list is empty while the allowlist is off, as in this entry:

```json
{
  "type": "string_list",
  "name": "ip_allowlist_ip_ranges",
  "value": []
}
```